The Clinical Trial Protocol skill (`skills/clinical-trial-protocol`) is a Claude Code skill in the Claude for Healthcare plugin, published in the GitHub repository anthropics/healthcare. It generates clinical trial protocols for medical devices or drugs (phase 2 or 3), working from NIH/FDA guidelines and from research on similar trials. Its README labels the output a preliminary protocol only: a generated document does not constitute an official FDA or IRB determination or approval.